**Environments and deployments: two request bodies compared**

An *environment* and a *deployment* are separate resources in Claude Managed Agents, the beta API enabled by `anthropic-beta: managed-agents-2026-04-01`. The environment holds runtime settings, while the deployment launches sessions on a schedule and refers to an environment by ID.

CreateEnvironment asks for a `name` string, which is required. Beside it sit an optional `description`, a `metadata` object of key-value pairs, and `config`. Three keys appear in `config`: `type`, which is `cloud` or `self_hosted`; `networking`, a union whose `type` is `unrestricted` or `limited`; and `packages`, an object.

```json
{
  "name": "report-builder",
  "description": "Runs the reporting agent",
  "config": {
    "type": "cloud",
    "networking": { "type": "unrestricted" },
    "packages": { }
  },
  "metadata": { "team": "analytics" }
}
```

CreateDeployment has two required fields, `agent` and `environment_id`. It additionally takes `name`, `async_tools` (for instance `{"type": "enabled"}`), `initial_events` and `schedule`.

The deployment's `agent` follows the CreateSession rules, which leaves three ways to write it:

- a string agent ID, such as `"agent_abc123"`;
- `{type: "agent", id, version}`, which states a version;
- `{type: "agent_with_overrides", id, version?, ...}`, the form for session-local overrides.

What comes back from CreateDeployment describes the deployment's state. The response carries `status` and `paused_reason`, and within `schedule` it carries `upcoming_runs_at`, the next times at which the deployment will fire.

In the Python and TypeScript SDKs the two calls are `client.beta.environments.create` and `client.beta.deployments.create`, and both set the beta header automatically.